**Baseline Obligations in Anthropic's Cyber Verification Program**

Anthropic's Cyber Verification Program (CVP) grants access at named Access Levels, such as Defense Access and Red Team Access. A customer must meet the CVP Security Requirements for each level it holds and keep meeting them. The requirements apply both to Approved Users (the people approved to use the grant) and to Granted Workspaces (the workspaces the grant covers). One group of requirements holds at all Access Levels.

*Contact and change.* The customer provides Anthropic with a named security contact who may receive security and misuse alerts and is able to act on them. A material change to the customer's security posture, ownership, headquarters, or security contact must be reported to Anthropic within 30 days.

*Reporting.* Suspected breaches or misuse involving the grant must reach Anthropic within 72 hours. For a security incident the limit is 24 hours. The customer's Account team contact is one channel for these reports.

*Cooperation and review.* When Anthropic identifies abuse, the customer investigates within 48 hours and works with Anthropic to remediate it. Misuse inquiries need a response within seven days. Anthropic may also ask for evidence of compliance with the requirements.

*Identity.* Each Approved User signs in as themselves. Shared sign-ins, seats, sessions, and workload identities are not permitted. Browser extensions or proxy tools are also not permitted when they expose a session to people who are not explicitly Approved Users meeting all the requirements. User profiles stay enabled on the Granted Workspace so that requests can be attributed to a named user or workload identity.

When an individual holds the grant, only Incident Reporting, Cooperation, and Ongoing Review from this group apply, alongside separate rules written for individuals.